**Protected health information and zero retention in the Claude sidebar**

Protected health information must stay out of the Claude sidebar in Google Docs, Sheets, and Slides, because coverage for HIPAA-ready organizations does not extend to it. Teams that want nothing retained have no option there today: standard retention is in force, and the lack of third-party inference support leaves no zero-retention way to deploy. In Enterprise control terms, Zero Data Retention (ZDR) is unavailable for the Claude for Google Workspace beta.